`remote-payroll-and-payslips` belongs to the Remote.com plugin for Claude and serves both employees and employers. With it, they can view payslips, salary history and payroll breakdowns in Remote. The skill is meant for moments when a user mentions payslips, pay stubs, paychecks, salary, net pay, deductions or a payroll period, among other payroll topics.